**Workshop handout: four questions to ask before replacing the Claude SDK tool runner**

The tool runner (beta, in the Python, TypeScript, Java, Go, Ruby, PHP and C# SDKs) executes your tools and repeats API calls until Claude stops calling tools. It is the default for custom-tool agents on the Messages API. Rust developers use the manual loop. Everyone else can work through these questions in order.

1. **Is any tool async?** An async tool answers a slow call right away with `status: "running"`. The runner doesn't support that. Write the loop by hand, and keep it going past `end_turn` while a call is running so that its result can be sent.

2. **Do you need human-in-the-loop approval, custom logging or conditional execution?** Use the manual loop. Error interception and result modification don't count here, since the runner handles both.

3. **Do you want to own the entire loop?** Good grounds are a custom transport, request shapes that the SDK cannot build, per-token streaming on an SDK whose runner lacks it, a wish to avoid the beta dependency, or control flow that doesn't fit per-turn hooks, such as unrelated work interleaved mid-loop.

4. **Is the objection a misconception?** "It forces a schema library on me" is false: `betaTool()` in TypeScript and `@beta_tool` in Python accept raw JSON Schema without Zod or Pydantic, and other SDKs use plain structs, maps or classes. "I can't tell which turn is last" is false as well, because the last yielded message is the final response. Most SDKs also have a one-shot variant: `runner.until_done()`, `runner.runUntilDone()` or `RunToCompletion()`, depending on the SDK.

Three answers of "no" followed by a "yes" leave you on the runner.